**Q: Choosing between Python and TypeScript for the Claude Agent SDK. I assume hook support is identical in both?**

It isn't quite identical. Hooks are callbacks that fire at specific points in the agent loop, and both SDKs support these commonly used events:

- `PreToolUse` and `PostToolUse`, before and after a tool call
- `UserPromptSubmit`, when a prompt is sent
- `Stop`, when the agent finishes
- `SubagentStart` and `SubagentStop`, when a subagent spawns or completes
- `PreCompact`, before context compaction

Beyond those seven, the TypeScript SDK includes additional hook events that Python does not yet support. If your design relies only on the events listed here, either language works. For any other event, confirm that it's available in Python before you commit to that SDK.